Owen's support tool shows an agent's replies in a narrow panel where his team wants its own layout style. He built it with the TypeScript Claude Agent SDK, and he wants to tidy what people see while the stored conversation stays exactly as Claude wrote it.

The `MessageDisplay` hook is made for this. Hooks are callbacks that run your code on agent events, and this one fires when an assistant message with text completes. It runs once per message and has the full message text, so Owen's formatter works on a whole reply. The hook can reformat the displayed text without changing the transcript.

He registers the callback under the `MessageDisplay` key in the `hooks` object of his `options`. The event exists only in the TypeScript SDK, so a Python version of the tool couldn't use it.